**My PeakVI clusters look muddy, and on the UMAP the cells mostly group by sample. What should I check?**

Those are two separate entries in the troubleshooting table of the scvi-tools skill's PeakVI reference, in Anthropic's bio-research plugin. Poor clustering is put down to too few informative peaks, and the remedy is to use variable peaks, meaning those with high variance. When batch dominates the results, the listed cause is strong technical effects, and you should make sure `batch_key` is set. Both fixes look like this in code:

```python
from sklearn.feature_selection import VarianceThreshold

selector = VarianceThreshold(threshold=0.05)
selector.fit(adata.X)
adata = adata[:, selector.get_support()].copy()

scvi.model.PEAKVI.setup_anndata(adata, batch_key="batch")
```